A hackathon is over, and Lena wants to retire her travel bot's saved memories on Amazon Bedrock from a terminal, without writing a program. One curl command is enough.

Her bot's memories live in a memory store, the named container for agent memories in Claude Managed Agents on Amazon Bedrock. The beta archive endpoint is called with a POST that has no request body:

```bash
curl https://bedrock.$AWS_REGION.amazonaws.com/anthropic/v1/memory_stores/$MEMORY_STORE_ID/archive \
    -X POST \
    -H 'anthropic-version: 2026-10-21' \
    -H 'anthropic-beta: managed-agents-2026-04-01' \
    --aws-sigv4 "aws:amz:$AWS_REGION:bedrock" \
    --user "$AWS_ACCESS_KEY_ID:$AWS_SECRET_ACCESS_KEY" \
    -H "x-amz-security-token: $AWS_SESSION_TOKEN"
```

Lena sets `MEMORY_STORE_ID` to the store's `memstore_...` ID, along with her AWS region, access key ID, secret access key and session token. She reads the ID once more before pressing Enter, because archiving can't be reversed.